Which project gets the usage once a claude.ai upgrade has split a project into an archived classic one and an upgraded one in the new projects experience? The start time of the chat or session decides. New work runs in the upgraded project. Usage from anything begun earlier than the upgrade is counted under the classic project, along with the project tags (beta) set on it.